**Q: Our stack is all JavaScript. Does the PDF skill in Anthropic's research agent demo offer anything for us, or is it Python only?**

It covers JavaScript as well. The pdf skill's advanced reference, `research-agent/.claude/skills/pdf/REFERENCE.md` in anthropics/claude-agent-sdk-demos, lists pdf-lib under its JavaScript libraries. It describes pdf-lib as a powerful JavaScript library for creating and modifying PDF documents in any JavaScript environment, and gives its license as MIT. Two worked examples come with it. One loads an existing PDF, adds a page with text and saves the result. The other builds an invoice-style PDF from scratch with embedded fonts, a rectangle and table-like rows.